A call from Claude to act on your browser or desktop goes through several steps. First it meets the checks you have set up. If it passes, it is forwarded to the driver, which is the code that operates the browser or desktop. The driver's return value then becomes a `tool_result`. The Anthropic SDK performs this checking, forwarding, and result building when you use its beta browser or computer toolset in Python or TypeScript.